Converting a token count into a word count requires knowing which Claude model is involved. About 750k words per 1M tokens is the estimate for models older than Claude Opus 4.7. Roughly 555k words, or 2.5M Unicode characters, per 1M tokens is the estimate today. The gap comes from the current tokenizer, which arrived with Claude Opus 4.7. Both figures are approximations.